A rejected IAM grant can stop you partway through linking a Google Cloud project in the Verification Portal for Claude Platform. The command reports “do not belong to a permitted customer”, or in some cases “not in permitted organization”. Both arise when grants are allowed only to your organization's members, a restriction that Google Cloud enforces through a domain-restricted sharing policy.